Consider an agent in Claude Managed Agents that wants to use a tool needing approval, or that has called a custom tool whose result must come from the application. The next move belongs to the client, which should supply the confirmation or result and keep reading the stream. The session marks this state with a `session.status_idle` event whose `stop_reason.type` is `requires_action`. Applications on a self-hosted sandbox should also check that a tool call really is pending, because the same value with no pending call indicates a worker failure.